In canvas-design, a visual art skill for Claude in Anthropic's anthropics/skills repository, a "design philosophy" means an aesthetic movement. It is not a layout or a template. The philosophy is meant to be interpreted through form, space, color and composition, and through images, graphics, shapes and patterns, while text stays minimal and serves as a visual accent. The skill likens creating the philosophy to writing a manifesto for an art movement, and likens the phase after it to making the artwork.